To run a single Claude Code session without fast mode (the faster option with a higher per-token cost) while leaving your settings files unedited, use an environment variable. Its effect lasts for that session only, and it outranks the `fastMode` settings key, so `"fastMode": true` has no power to re-enable fast mode during that session. The variable's name is `CLAUDE_CODE_DISABLE_FAST_MODE`.